No second request is needed to learn the final usage of a reply that was just streamed to the screen. A single stream from `client.messages.stream` in the Anthropic Ruby SDK serves both purposes for a Claude API call. Print the pieces through `stream.text`, and afterwards ask that very stream for `accumulated_message`.

```ruby
stream.text.each { |text| print(text) }

message = stream.accumulated_message
puts message.usage.output_tokens
```

Reversing these steps loses the live text, since `stream.text` yields nothing once the stream has been consumed.